An online candle shop already sends its campaigns through Klaviyo. The owner wants a finished series of emails, and she also needs to know how to turn it into something her sending platform runs automatically.

The email-sequence skill in Anthropic's Marketing plugin covers this case when an email marketing tool such as Klaviyo, Mailchimp or Customer.io is connected. It tells Claude to do three things. Claude references how to set up the sequence as a flow or automation in that platform. It notes platform-specific features worth using, such as smart send time, conditional splits and A/B testing. It also maps the branching logic, meaning the alternate paths based on engagement, to the platform's visual flow builder concepts.

A branch such as sending a softer follow-up to people who opened but did not click is thus described in her builder's terms. These instructions apply only when such a tool is connected.